**Q: I'm calling Anthropic's `/v1/organizations/analytics/usage` with plain HTTP. I assumed my key header would be enough. Is anything else required?**

The key alone isn't enough. That endpoint belongs to the Usage and Cost Analytics API, which is in beta, and every request to it needs two more headers: an `anthropic-version` header and this beta header:

```text
anthropic-beta: analytics-usage-cost-2026-08-24
```

The same pair is required on the API's other endpoint, `GET /v1/organizations/analytics/cost`.

You only have to add them yourself when you build the HTTP request directly. Anthropic's SDK and the `ant` command-line tool attach both headers automatically, so a call made through either one needs no header handling from you.